Secrets and sensitive files should stay out of a Claude Managed Agents (beta) sandbox that has full outbound access. That situation comes up when a job must read sites that nobody can name in advance, so a host list will not work. The environment mode that covers it is `unrestricted`, and its egress applies to everything in the sandbox, beyond `web_search` and `web_fetch`. Someone building this for another person should offer the mode with that warning and let that person decide. When the sites are known, `limited` networking confines the web tools to the entries in `allowed_hosts`.